The `mid-conversation-tool-changes-2026-07-01` beta was added to the Anthropic Ruby SDK in version 1.60.0, released on 2026-08-06. Although the name carries the date 2026-07-01, the SDK release came in August. About two weeks earlier, version 1.59.0 (2026-07-24) had added tool addition and tool removal blocks, together with `tool_change` events.